Replies to restaurant reviews are drafted by one Claude model and scored by a second model acting as judge. The developer's eval script multiplies tokens by prices as it goes, and it forgets the judge's calls entirely.

Under Claude Platform's hill-climbing workflow (`/claude-api hillclimb`, which iterates on an app against a fixed eval), the runner calculates no cost. It records `model` and `usage` on each `results.jsonl` row, plus `judge_model` and `judge_usage` for judged cases. Afterwards, `cost_usd` is derived by pricing `usage` at the rates of `model` and adding `judge_usage` at the rates of `judge_model` when those keys are present.

The full report viewer performs this derivation when it is on disk. Otherwise the cost is computed row by row at reporting time, with cache writes priced at 1.25× input. The status table's `$/run` and `spend` figures come from these values.